# Code Review: A Remote-Only Entry for the MCP Registry

**Change under review:** a teammate is listing a weather Model Context Protocol (MCP) server that exists only at a remote endpoint, and submitted this `server.json`, the metadata file sent to the MCP Registry:

```json
{
  "$schema": "https://static.modelcontextprotocol.io/schemas/2025-12-11/server.schema.json",
  "name": "io.github.my-username/weather",
  "title": "Weather",
  "description": "A remote MCP server for weather information.",
  "repository": {
    "url": "https://github.com/my-username/mcp-weather-server",
    "source": "github"
  },
  "version": "1.0.0"
}
```

**Blocking: `remotes` is missing.** A remote-only server's `server.json` must include that entry. Add it after `version`:

```json
"remotes": [
  { "type": "streamable-http", "url": "https://weather.example.com/mcp" }
]
```

**Fine as is: no `packages`.** A remote-only server can omit that field.

**Remove the npm tasks from the plan.** The description proposes installing Node.js, opening an npm account, adding `mcpName` to `package.json` and publishing to npm. All four are skipped for a server available only at a public remote endpoint, whose metadata is published without a package. The next step is installing `mcp-publisher`, the official CLI tool for publishing to the Registry.

**Check the URL yourself.** It has to be publicly accessible. The Registry, under any authentication method, verifies control of the namespace in `name` but not control of the remote URL, so a successful publish is no evidence that we control the address we listed.

**Note for the team:** the Registry is in preview, and breaking changes or data resets may occur before general availability. Report issues at https://github.com/modelcontextprotocol/registry/issues.